Rows can be read from a BigQuery table without incurring a query cost, as long as storage order is acceptable. The request takes `maxResults` and `selectedFields`, and it is positioned with either `pageToken` or `startIndex`; the two are not used together. It is sent as `GET /projects/{p}/datasets/{d}/tables/{t}/data` (project, dataset, table), and the method's name is `tabledata.list`, as recorded in the bigquery plugin's bigquery-api skill from anthropics/claude-tag-plugins.